**Three of our four servers were restarted during an access cutoff, and the fourth is busy. Close enough?**

Not yet. In self-hosted Claude Managed Agents, stopping an agent's access under a workload authorization grant (beta) is incomplete while any server is left unrestarted. Servers hold the OAuth tokens that sessions obtained through grants, and until all of them have restarted, a held token works again if the MCP server's entry is added back to the agent. The restart comes third, after removing the entries and toolsets and after the authorization server refuses the agent and revokes its tokens. One step remains afterward: if any other vault credential exists for that MCP server, revoke it at the place that issued it.